`--upgrade` tells `ant apply`, the Claude CLI command that manages API resources from files, to re-resolve skills referenced by GitHub URL, in the form `https://github.com/<owner>/<repo>/tree/<branch>/<dir>`. Without the flag, each such skill stays pinned to the commit recorded in the lockfile, `claude-lock.json`.

```bash
ant apply --upgrade
```